Since real file removals cannot be taken back, Sofia, a developer at a nonprofit, wants to build her admin tool against a fake server first. She needs to know what a successful answer looks like so that her stub imitates it faithfully.

A successful call to the Delete file endpoint of the Claude API's Compliance API, `DELETE /v1/compliance/apps/chats/files/{claude_file_id}`, returns HTTP status 200 with a JSON body such as:

```json
{
  "claude_file_id": "claude_file_xyz789",
  "id": "claude_file_xyz789",
  "type": "claude_file_deleted"
}
```

Her stub should therefore answer 200 and include a body. In it, `claude_file_id` names the deleted file, `id` is a deprecated duplicate with the same value, and the optional `type` confirms the deletion. On the real endpoint, this response means that the file has been permanently deleted.